A platform engineer at a game studio has an offboarding bot that prints "failed" whenever it cannot take a person out of the studio's organization. Colleagues keep asking him why a given attempt failed, and the bot has no answer.

The bot calls the Claude API's Remove User endpoint, `DELETE /v1/organizations/users/{user_id}`, and the reason can be read from the response body. Errors specific to this endpoint appear as the value of `error.details.error_code`. The codes are `cannot_remove_last_member` (HTTP status 400), `api_key_requester_unconfirmed` (403), `sandbox_egress_restricted` (403) and `concurrent_membership_change` (409).

These four codes do not cover every failure, because Remove User, like any method, can also return the general HTTP errors. He updates the bot to print `error.details.error_code` for the known codes and keeps a fallback branch that reports the HTTP status for other failures.